**`POST /v1/tunnels/{tunnel_id}/certificates`**

This Tunnels REST API endpoint uploads a certificate authority (CA) certificate to an MCP tunnel on Claude Platform, where MCP tunnels are in research preview.

```
POST /v1/tunnels/{tunnel_id}/certificates
```

A tunnel can hold up to two active CA certificates at a time. That allowance is what makes zero-downtime rotation possible. The server certificate that the tunnel proxy presents must be signed directly by a CA registered on the tunnel.